**Checking a branch for vulnerabilities before merging**

To examine just the work on a Git branch, commit the edits that should be examined and put the remaining ones aside with `git stash -u`. Then open Claude Code and run `/claude-security`. If your branch contains commits that aren't on its base, the Claude Security plugin's menu includes an option to scan that diff alone, which is called a change scan. When you would rather not commit and stash first, run a full scan instead, since a full scan reads the working tree.